**Restoring an inherited connector in Claude for Government**

An inherited connector comes back into force once the same-named connector that overrode it is deleted. Suppose an organization owner in Claude for Government added a connector with the same name as one set for the tenant: deleting the organization's entry makes the tenant's apply again. The deleted entry leaves all products that received it as soon as the change takes effect. Deletion is done on the **Connectors** card by clicking the connector's remove button.